Silent generalization, meaning the habit of carrying an instruction from one item over to similar items without being told to, is something Claude Sonnet 5 does not do. The model interprets prompts literally and explicitly, and the effect is strongest at lower effort levels. A formatting rule written for one section of a document therefore stays with that section. To have the rule cover the whole document, state its reach in the prompt:

```text
Apply this formatting to every section, not just the first one
```